Credentials for managing admins through the Admin API (inviting an admin, granting the admin role, changing or removing an admin) come in three kinds for a Claude Console organization:

- An access token from signing in with the `ant` CLI works if you are an admin. With IP allowlisting on, use it from an address on the list.
- An access token from a federation rule with the `org:admin` scope does not work.
- An API key works only if an admin turns on the exception for API keys. A personal key or service account key also needs a linked account that is an admin.